Pressing Enter in Claude Code doesn't always send a prompt that contained invisible Unicode characters, because the cleaned version may be put back for review. If your text returns with an invitation to look it over, no message has gone out, and Enter submits it exactly as displayed; that notice reads like `Removed 3 invisible characters · review your prompt · enter to send`. In the other case the input box decides the meaning, with an empty box for a sent prompt and remaining text for one that needs Enter again. That notice reads like `Removed 3 invisible characters from your prompt`.